A data engineer at a school district is debugging his Slack bot. Questions reach the analyst with an odd code in angle brackets at the front, and the bot crashes whenever someone asks a question without attaching a spreadsheet.

The Claude Cookbook's Python Slack data analyst bot for Claude Managed Agents (April 8, 2026) parses the event in three lines of its Bolt for Python `app_mention` handler:

```python
thread_ts = event.get("thread_ts") or event["ts"]
question = event["text"].split(">", 1)[-1].strip()
slack_file = (event.get("files") or [None])[0]
```

The first line picks the thread to reply in, using `thread_ts` when the event has one and the message's own `ts` otherwise. Mention text arrives as `<@BOTID> question`, so the second line splits once on `>` and keeps what follows. The third takes only the first attached file, and yields `None` when nothing is attached.